A code reviewer hesitates over a hotfix for a museum audio-guide chatbot on `claude-haiku-5-5`. The service has always left the `thinking` parameter out, and the patch adds it to stop a Claude API 400 saying a thinking block "is bound to a different conversation". Would that switch on a new mode for every visitor?

It would not. Models with preserved thinking, `claude-haiku-5-5` among them, think adaptively by default, so spelling out `"adaptive"` changes nothing else:

```json
{
  "thinking": {
    "type": "adaptive",
    "block_binding": {
      "prefix_mismatch_behavior": "drop_block"
    }
  }
}
```

The one new behavior is `"drop_block"`, which discards thinking blocks invalidated by changes to earlier content. It requires the beta header `anthropic-beta: thinking-binding-controls-2026-08-01`, and it can cost more and affect quality and latency. This reasoning covers requests that omit `thinking`. Requests that turn thinking off should have the thinking removed by hand instead.